# Decision guide: which activity type answers a question about Smart Report access?

Smart Reports, the aggregate usage analyses that an organization runs, have two renderings. The default one identifies no member of the organization. The attributed one ties findings to individual members. The Compliance API endpoint `GET /v1/compliance/activities` treats them separately, so choose the value for `activity_types[]` by the question you are asking.

**Was the default rendering opened or downloaded?** Filter on `claude_insights_report_viewed`. It covers viewing and downloading alike.

**Was the attributed rendering opened or downloaded?** Use `claude_insights_report_attribution_viewed`. Such access is logged under its own type, so a query for `claude_insights_report_viewed` alone misses it. To see both, pass both:

```http
GET /v1/compliance/activities?activity_types[]=claude_insights_report_viewed&activity_types[]=claude_insights_report_attribution_viewed
```

**Did the set of people with access change?** Look at `claude_insights_report_sharing_updated`. It is written when an organization admin, or the delegate who ran the report, alters which members may open it by link, or whether those members may open the attributed rendering. A delegate is a member whom the organization permits to run reports on a limited scope.

**Did anyone rate the report?** `claude_insights_report_feedback_submitted` answers this. Feedback can come from three sources: an organization admin, the delegate who ran the report, or a member with whom it was shared.

**What score did they give, and what did they write?** The feedback activity cannot tell you. It notes which report received feedback, and the ratings and the written comment are not part of it.